**Routing memo: three data requests about Claude usage, three different sources**

An administrator of a Claude Enterprise organization received the requests below. Each one maps to its own feature.

**Request from FinOps: "How much are we using and spending?"**
Send this to the analytics APIs. Anthropic offers two, the Claude Enterprise Analytics API and the Claude Code Analytics API, and both return usage and cost figures in aggregate for IT, FinOps, and platform teams. The Compliance API is built for another question: it hands security, legal, and compliance teams per-event records. Because the two families have different keys and separate provisioning, FinOps needs its own analytics access even where the Compliance API is already set up.

**Request from an organization owner: "I'd like a spreadsheet of recent events, once."**
The audit log export covers this. In claude.ai, open **Organization settings**, then the **Data and privacy** page. Owners and primary owners can download a CSV of organization events there. The export is its own feature and is not part of the Compliance API.

**Request from security engineering: "We want events pulled by a script every day, with chat content when needed."**
The export falls short on three counts. Its lookback window is capped, CSV download is the only output, and chat, file, and project content is out of its reach. Ongoing programmatic use should standardize on the Compliance API, whose endpoints live under `/v1/compliance/*`.